**How does a customer keep our app from overspending on their Claude account?** *New to this. Do I set a limit on my side for them?*

The controls are on the customer's side. In Linked billing (beta, part of Claude Platform OAuth), your app bills Claude API requests to a customer's linked organization, and two of their limits apply: the monthly spend cap they set for your app, and their organization's monthly spend limit. Reaching either one causes the API to refuse requests billed to them.

The spend limits you set for your own organization and its workspaces don't apply to those requests. Your usage tier's monthly spend cap is separate: once your organization reaches it, all its requests are refused, including customer-billed ones.